**I'm new to user profiles. Everything under `programs` is `null`. Were my customers rejected?**

A `null` is not a rejection. In the `programs` field of a Claude Platform user profile, each program key holds one of two things. The first is `null`, which means Anthropic has no status to give for that program. The second is an object with a `status`: `active` if the program applies to the profile, and `pending` or `rejected` if it doesn't. A rejection would therefore appear as an object whose `status` is `rejected`.

Seeing `null` on all keys has a known cause worth checking: that is what you get when Anthropic hasn't enabled programs for your organization. In code, handle `null` before reading `status`.